**Letting Claude decide how much to think: the right place for the setting**

Wanting Claude to judge for itself when to reason can tempt a developer to write `adaptive` into the effort field of a Claude API request. That is a mistake. Effort values are levels of work, namely `low`, `medium`, `high`, `xhigh` and `max`, with support depending on the model. Self-directed reasoning is a mode of thinking, a separate control from effort. The word `adaptive` belongs to that thinking control, and the `effort` parameter should not receive it.